Every Friday, the developer of a birdsong-identification app copies consumption figures into a spreadsheet by hand. She tries to automate the chore with the identity that the app already uses on Claude Models on Google Cloud (Anthropic managed), and each report request fails with HTTP 403.

That identity holds only `roles/claude.user`, a predefined Google Cloud IAM role that covers workspace resources. The usage and cost reports need two permissions that this role lacks:

| Route | Permission |
| --- | --- |
| `GET /v1/organizations/usage_report/messages` | `usageAnalytics.list` |
| `GET /v1/organizations/analytics/usage` | `usageAnalytics.list` |
| `GET /v1/organizations/analytics/cost` | `costAnalytics.list` |

Of the three predefined roles, `roles/claude.admin` alone contains them. She grants that role on the Google Cloud project to the identity that runs the report job, and retries the requests.